**Putting a hard stop on one slow integration**

Hana, a data analyst, uses Claude Code with a warehouse integration whose queries sometimes run on and on while steadily reporting progress. She wants those calls cut off after ten minutes without affecting her other tools.

The integration is an MCP (Model Context Protocol) server, and Claude Code supports a per-server time limit. Hana adds a `timeout` field, in milliseconds, to that server's configuration entry:

```json
"timeout": 600000
```

The value must be at least 1000. It caps the whole tool call, even while the server reports progress, so the progress updates don't extend the ten minutes. The field also overrides `MCP_TOOL_TIMEOUT`, the environment variable that limits MCP tool calls across servers, so the warehouse server follows Hana's value even if that variable is set.